Migration work that usually occupies large teams for years is the target of a Claude-powered product aimed at IT leaders. Its AI agents build a map of code, configuration and data across the company's entire estate before planning and carrying out the migration. The vendor, Tessera AI, says in its Claude Marketplace listing that this compresses modernization timelines while putting core operations at less risk.